Stale packages in a Claude Code cloud session after editing an `.npmrc`, a workspace's `package.json`, or a `postinstall` script's inputs mean the SessionStart install script isn't hashing those files. The script, `scripts/install_pkgs.sh`, reinstalls only when a listed file differs, so extend the list in the line that writes the hashes:

```bash
hashes=node_modules/.install_pkgs.sha256
if ! sha256sum --check --status "$hashes" 2>/dev/null; then
  rm -f "$hashes"
  if npm install; then
    sha256sum scripts/install_pkgs.sh package.json package-lock.json > "$hashes" || rm -f "$hashes"
  fi
fi
```

Removing the file up front forces a retry after failures. Because only a successful install writes `node_modules/.install_pkgs.sha256`, its absence is the cue to have Claude run `npm install` and report the error.